**Who decides what when an invite is created in Claude Enterprise**

A developer building a form on top of `POST /v1/organizations/invites` in the Admin API has to know which inputs the form can offer. For a Claude Enterprise organization, the decisions are divided as follows.

**The caller chooses** the `email`, the `role` and, optionally, the groups in `rbac_group_ids`. The role picker needs two entries, because `user` and `managed` are the only accepted values.

**The server chooses** `expires_at`, so the form displays the date after creation. On plans that draw members from a finite seat pool, the server also picks the seat: it comes from the lowest tier that has availability. The API has no tier parameter, so a tier selector would have nothing to send.

**The key limits** what the form can submit:

| Request | Scopes |
| --- | --- |
| `user`, no groups | `write:members` |
| `managed` | `write:members` and `write:rbac_groups` |
| Non-empty `rbac_group_ids`, either role | `write:members` and `write:rbac_groups` |

Assigning groups needs the second scope because a group can confer the permissions of its roles.

**The organization's plan management controls** seat purchases. An invite request never buys a seat. With none free, it fails with 400, and the remedy is to add seats there and send the request again.

**Existing records can block** the request. A 400 comes back when the address already has a pending invite or already belongs to a member, and the error names that existing resource.

**The identity provider can rule out** the whole form: where it provisions users automatically through JIT or SCIM, invites cannot be created through the API. When the request does succeed, the call itself sends the invitation email.